Long-running agent sessions can gather more information than the context window handles, especially when all relevant material is loaded up front. An alternative on the Claude API is to have the agent save its findings to files and fetch them on demand, leaving the active context for the current task. This approach is known as just-in-time context retrieval, and the memory tool, offered for all Claude 4 and later models, is the feature that supports it.